A hobbyist running an older copy of the email-agent demo from the anthropics/claude-agent-sdk-demos repository notices that his stored emails have nowhere to record the identifier that the mail server gives each message. He is about to add a column of his own.

The demo already has a migration for this, so a home-made column is unnecessary. The `add-imap-uid.sql` migration, dated 2025-10-28, added an `imap_uid` column to the `emails` table for storing IMAP server UIDs, the message identifiers on the IMAP mail server. The file sits in `database/migrations` and can be applied to the SQLite database like this:

```bash
sqlite3 database/emails.db < database/migrations/add-imap-uid.sql
```

One limit applies: emails that were already stored get `NULL` in the new column, and only emails synced after the migration have UIDs filled in.